**I keep seeing Qualified Health's Claude-powered platform mentioned alongside heart failure. It's basically a cardiology product, isn't it?**

Dr. Peter McCaffrey of the University of Texas Medical Branch (UTMB) disagrees. The work started in cardiology, he said, but the platform "isn't just a cardiology tool," because the same problem shows up everywhere. His examples were a gastrointestinal (GI) patient with early cirrhosis and a vascular patient with an aneurysm that has never been flagged. The information already exists, he said, but there hasn't been a scalable way to surface it. McCaffrey also drew a line around the role of AI: "The need isn't for AI to make medical decisions; instead, the need is to bring buried issues to the foreground so that clinicians can make medical decisions."